**Decision guide: which QuickDesign skill file does a request open?**

The QuickDesign CLI skill, published as the `quickdesign` plugin in Anthropic's claude-plugins-community GitHub repository, contains a decision tree that routes Claude to a document according to the type of job. The questions below follow it.

*Is the request a UGC, talking-avatar, promo, explainer or multi-segment ad?* Claude reads `pipelines/ugc-video.md` first and `models/seedance-2.0-r2v.md` second.

*Is it an image edit, such as a new angle, a changed state or several products composed together?* The starting point is `models/nano-banana-2.md`, followed by `references/multi-reference-pattern.md`.

*Does the user want a cinematic single shot where audio quality drives the choice?* The card for Sora 2, `models/sora2-i2v.md`, covers clips of 4, 8 or 12 seconds. This branch opens only when the user explicitly opts in, for example by saying "use Sora 2".

*Did a lookup in Spy Brands, QuickDesign's competitor ad library, come back empty?* For a `spy brands --search` with 0 results, `references/spybrands-add-on-miss.md` has Claude confirm, resolve the brand's Facebook page and then use `spy add`.

*Is the user on claude.ai in the web browser and asking about QuickDesign?* The answer lies in `references/connecting-claude-ai-via-mcp.md`, which covers connecting via MCP and separates what is available there from what is CLI-only.

*Does the user want designs published to Meta, or their own Meta ad performance analyzed?* `references/deploy-meta.md` documents the `meta` commands. Designs published this way go up as PAUSED Meta ads, and the same commands offer insights, report and radar analytics.